**Q: Saw `"allowed_callers": ["direct"]` on a Claude web fetch tool definition. What's it for?**

A: It switches off dynamic filtering, the feature where Claude writes and runs code to filter fetched content before it reaches the context window. That matters for zero data retention (ZDR). Web fetch is available on every Claude model and is ZDR eligible, but `web_fetch_20260209` and later versions are by default not eligible for Legacy ZDR or EFS ZDR because they use dynamic filtering.

```json
{"type": "web_fetch_20260318", "name": "web_fetch", "allowed_callers": ["direct"]}
```

Two further limits apply to ZDR eligibility. Restrictions apply to Covered Models, and website publishers might retain request data, such as fetched URLs and request metadata, according to their own policies.